# How to pilot Claude Code on Claude for Government with one test device

Claude Code, the command-line tool, is in early access in Claude for Government and needs version 2.1.336 or later for this setup. Managed settings are the system-level file, profile, or policy that points it at your agency's gateway. Prove them on a single machine before the wider rollout. Use an administrator account to place them at the location for that operating system, then switch to an ordinary user account for every check below.

**Step 1: View the sign-in screen.** As a user who has not signed in, start `claude` in a terminal. If that user has used Claude Code on the device before, run `/login` at the Claude Code prompt. The **Cloud gateway** screen, showing your gateway address, should be the only sign-in option.

**Step 2: Test the `env` block.** Do this before signing in:

```text
claude doctor
```

With the standard installer or an npm install, auto-updates should be reported as disabled by `CLAUDE_CODE_DISABLE_NONESSENTIAL_TRAFFIC`. That variable comes from the `env` block, so the report shows the block arrived. Homebrew, WinGet, and Linux package installs say instead that the package manager manages updates.

**Step 3: Read the status.** Sign in, then run `/status` inside Claude Code and compare:

| Field | Expected value |
| - | - |
| **API provider** | **Cloud gateway** |
| **Gateway URL** | Your gateway address |
| **Setting sources** | Includes **Enterprise managed settings (remote)** |

**Step 4: Push a change through.** On the **Config** page, alter one visible setting under Claude Code for a test organization. Open a new Claude Code session as a member of that organization and verify that the change applied.